The person credited with inventing Claude Code, according to the claude.com page for the "Claude Code for Financial Services" webinar, is also listed there as Anthropic's Head of Claude Code. Both descriptions refer to Boris Cherny, whose name and job title form part of the webinar's full title and who is one of its featured speakers.